**Are user complaints too unusual to be good test cases?**

*Our tracker has a pile of tickets where our Claude-powered assistant gave a bad answer. I was going to skip them when building an eval, since they seem like outliers.*

Use them. Bug reports, support tickets and "this went wrong" examples are often the most valuable eval inputs for a Claude app, because each one is a case that someone complained about. In the order of preference for input sources they rank second, after production transcripts or logs and ahead of hand-written or synthesized cases. Your tracker is exactly the kind of place to look. Teams without an obvious pile should ask whether there is a channel or tracker where such reports collect.